An administrator of a HIPAA-ready organization on the Enterprise Admin Console sees **Search and reference chats** already off for new users of Claude Desktop on third-party (3P). Then a user shows him Claude quoting an earlier task.

The toggle starts on everywhere except in such an organization. A toggle that starts off stops only the search across sessions. In a task, Claude can still list and read the user's other tasks, and in a chat it can still open the artifacts of other sessions. To stop both, he adds both names to `disabledBuiltinTools` in the configuration source that applies on the device:

```json
[
  "mcp__session_info__list_sessions",
  "mcp__session_info__read_transcript"
]
```

The second name also removes project chats, where Claude starts and reads a project's threads. In a task, Claude can still open artifacts that other sessions made.